**What `mode` `ro` doesn't stop on an SSH host**

An `allowedWorkspaceFolders` entry with `mode` set to `ro` leaves the folder open to several programs in a Claude Desktop SSH remote session. These include:

* Shell commands on a host where Claude Code's sandbox doesn't run
* MCP servers on the host
* Hooks from Claude Code's configuration on the host
* Mods in plugins installed on the host
* Hooks of plugins that Claude Desktop copied there
* The session's terminal, including commands Claude runs in it
* Claude Desktop and Claude Code, which can create git worktrees inside the folder